# Decision Guide: Cost Ceilings for Haiku 5.5, Sonnet 5.x and Opus 5.6

When a Claude API project starts from a fixed token budget, the price list shows which models fit. This guide compares cost only. All rates are USD per MTok (million tokens). A cache write stores a prompt prefix in the 5-minute or 1-hour prompt cache, and a cache read retrieves and refreshes it.

**If output must stay at or under $2.50 / MTok,** look at Claude Haiku 5.5. For prompts up to 100,000 tokens it charges $0.50 for output, $0.10 for input, $0.125 and $0.20 for the two cache writes, and $0.01 for reads. Past 100,000 prompt tokens, output costs $2.50, input $0.50, writes $0.625 and $1, and reads $0.05.

**If $10 / MTok of output is acceptable,** Claude Sonnet 5.6, Claude Sonnet 5.5 and Claude Sonnet 5 qualify. All three take $2 for input, $2.50 for a 5-minute write and $4 for a 1-hour write. A cache-heavy workload pays less on Sonnet 5.6 or 5.5, where reads are $0.10 against $0.20 on Sonnet 5. No reserve is needed for a Sonnet 5 price rise: its $2/$10 rate, first announced as introductory through August 31, 2026, is now standard, and the move to $3/$15 once set for September 1, 2026 will not happen.

**If the budget reaches $20 / MTok of output,** Claude Opus 5.6 and Claude Opus 5.5 come into range. Input is $4, cache writes are $5 (5-minute) and $8 (1-hour), and reads are $0.20. These two are the lowest-priced Opus versions listed, below Claude Opus 5 and its predecessors.